Switching a Claude Opus 4.7 workload between Microsoft Foundry hosting variants can change whether automatic context summaries are listed for it. The same holds for Claude Sonnet 4.6, Claude Opus 4.6 and Claude Opus 5.6. None of the four is on the threshold compaction list for Microsoft Foundry (hosted on Azure). The variant that includes them in this Messages API beta is Microsoft Foundry (hosted on Anthropic).